**Choosing a schema format for parsed JSON from Claude (TypeScript)**

A developer who wants Claude's JSON reply parsed against a schema is not tied to a single library. With the Anthropic TypeScript SDK, a plain JSON Schema object goes through `jsonSchemaOutputFormat`, and a Zod schema goes through `zodOutputFormat`. A schema from any library implementing Standard Schema goes through `betaStandardSchemaOutputFormat`, which currently lives in the beta namespace and pairs with `client.beta.messages.parse()`. Together these are the SDK's helpers for structured outputs.

```ts
output_config: { format: jsonSchemaOutputFormat(NumbersResponse) } // JSON Schema
output_config: { format: zodOutputFormat(NumbersResponse) } // Zod
output_config: { format: betaStandardSchemaOutputFormat(NumbersResponse) } // Standard Schema, beta
```

In each line, `NumbersResponse` is a schema written in the matching format.